# Options Memo: Reining In Claude Code Usage on Claude Platform

**Situation.** Claude Code use billed through the Claude Console has grown, and an engineering director wants to know which lever to pull. All four options act on the Claude Code workspace, which Anthropic creates automatically the first time a member signs in to Claude Code with a Console account. It keeps Claude Code traffic apart from other API workloads.

**Option A: per-user monthly spend limits.** This fits when the concern is how much each person spends in a month. The Claude Code workspace is the only workspace on Claude Platform that supports such limits.

**Option B: cap the rate-limit share.** Choose this when the concern is how much of the organization's limits Claude Code can take. Its usage is rate-limited separately, and admins set the cap under Rate limits in the Claude Console (`platform.claude.com/spending/rate-limits`).

**Option C: remove particular members.** A Claude Code API key is tied to its owner, so it stops working when that person is removed from the workspace or from the organization. The effect is specific to Claude Code keys. A workspace key keeps functioning after its owner's removal, so this option doesn't halt traffic sent with one.

**Option D: archive the workspace.** Archiving is far broader than the other three. It disables Claude Code sign-in through Console billing for the whole organization, affecting light and heavy users alike.

**Recommendation.** Start with A for individual budgets and add B to bound Claude Code's overall share. Reserve C for people who should no longer have access. Reject D, since the teams intend to keep signing in to Claude Code through Console billing.